**Q: What happens in the reg-gap-analysis skill (claude-for-legal, AI Governance plugin) when the legal database turns up almost nothing on a regulation?**

The skill's "No silent supplement" rule applies. If the configured legal research tool (Westlaw, EUR-Lex, regulator sites or a firm platform) returns few or no results for a regime's text, delegated act or guidance, Claude reports what was found and stops. It does not fill the gap from web search or model knowledge without asking. It offers four options: broaden the search query, try a different research tool, search the web, or flag the item as unverified and stop. Web results are tagged `[web search — verify]` and should be checked against the issuing authority before anyone relies on them. A lawyer decides whether to accept lower-confidence sources.